**Q: Where do I upload the server certificate for my MCP Tunnels gateway, and what does it need?**

It isn't uploaded to Anthropic. In MCP Tunnels (private beta), the MCP Gateway presents it during the inner TLS handshake, the layer that encrypts traffic from Anthropic's backend to your gateway. A certificate from your own PKI must:

- be signed directly by a CA registered on the tunnel
- have an AuthorityKeyIdentifier matching that CA's SubjectKeyIdentifier
- include a SAN DNS name matching `<route>.<tunnel-domain>`, where the wildcard `*.<tunnel-domain>` covers all routes
- include `serverAuth` if an ExtendedKeyUsage extension is present
- be within its validity period
- use RSA 2048-bit or larger, or ECDSA P-256 or larger, with a SHA-256 or stronger signature

The setup binary's certificates already comply.